`supplier-quote-request`, a Claude for Manufacturing skill, blocks on a supplier-caused flag (a marker that a nonconformance was caused by a supplier) when that flag is unapproved. Its reasoning is that a supplier-caused determination is a commercially significant claim, which needs a human owner before a sourcing action starts. The unapproved flag is reported as a finding that needs an owner and is not acted on. The skill also blocks on a flag with no `part_revision`, since the revision check cannot clear without one.